The `cold-start-interview` skill writes the configuration that every command in the corporate-legal plugin (Anthropic's claude-for-legal repository) reads from. For that reason the skill warns that a generic configuration gives generic output: a default materiality threshold, a default issues-memo format, a default consent style and a default closing-checklist structure. It says that the more specific the answers are, such as real materiality cuts, real resolution language and real house format, the more the outputs will look like they came from the user's desk.